Checking the spend limits of a few specific people in a Claude Enterprise organization does not require paging through the whole membership. A single request to the beta Claude API endpoint `GET /v1/organizations/spend_limits/effective` (Claude Enterprise only) can name up to 100 members by their tagged user IDs, such as `user_01WxYzAbCdEfGhJkMnPqRsTu`. Those IDs go in the optional `user_ids[]` query parameter, and the report then covers only the named members.